**An environment that missed the switch before GKE dropped `v1alpha1`**

An environment of self-hosted Claude Managed Agents that still uses Agent Sandbox `v1alpha1` can no longer be upgraded with Helm once GKE has removed that API version. Its sandbox chart must be reinstalled instead. Timing matters: hold off until `v1alpha1` has disappeared from the API versions that the cluster lists, and rehearse on a staging cluster if you can. You can recognize this situation when `helm upgrade` on the sandbox chart fails with the message `no matches for kind "SandboxTemplate"`.